month-end-prep and tax-season-organizer are two skills in the Claude Small Business plugin that produce material for an accountant. month-end-prep reconciles the books against the business's payment processors, flags what's off, and writes the close packet. tax-season-organizer either calculates quarterly estimated taxes or builds a year-end 1099 list, formatted for the accountant. Both come with the plugin, which is available on Pro, Max, Ultra, Team and Enterprise plans.